The `webhook-timestamp` header and the `created_at` payload field of a Claude Managed Agents webhook record different moments. `created_at`, a top-level JSON field with a value like `"2026-03-18T14:05:22Z"`, gives the time the event occurred. It does not tell you when Anthropic tried to deliver the notification. The clock for the delivery attempt is `webhook-timestamp`, one of the three headers on every delivery along with `webhook-id` and `webhook-signature`.